`com.anthropic.models.beta.agents` and `com.anthropic.models.beta.sessions.events` are two distinct packages for Claude Managed Agents in the Java SDK. The first contains `AgentUpdateParams`, which describes an update to an agent, the stored definition of model, system prompt and tools. The second contains `EventSendParams` and `BetaManagedAgentsUserMessageEventParams`, which are used to send a user message to a session. Both paths include `beta`.

```java
import com.anthropic.models.beta.agents.AgentUpdateParams;
import com.anthropic.models.beta.sessions.events.BetaManagedAgentsUserMessageEventParams;
import com.anthropic.models.beta.sessions.events.EventSendParams;
```